Before a book club splits into discussion groups, its organizer wants to see who has not been placed anywhere yet, with her own entry marked. The volunteer who writes the club's Windows app needs two calls from the Zoom Windows Meeting SDK.

Both belong to `IBOData`, the Data role that reads breakout room information. `GetUnassignedUserList()` returns the IDs of users who have no breakout room assignment. `IsBOUserMyself(userId)` reports whether an ID belongs to the current user. The Zoom plugin's breakout rooms example handles two empty cases the same way: a null list and a `GetCount()` of 0 both mean there are no unassigned users.

```cpp
IList<const zchar_t*>* unassigned = data->GetUnassignedUserList();
if (!unassigned || unassigned->GetCount() == 0) {
    std::cout << "[BO] No unassigned users" << std::endl;
    return;
}
for (int i = 0; i < unassigned->GetCount(); i++) {
    const zchar_t* userId = unassigned->GetItem(i);
    std::wcout << L"  - " << data->GetBOUserName(userId);
    if (data->IsBOUserMyself(userId)) {
        std::wcout << L" (me)";
    }
    std::wcout << std::endl;
}
```